**`Origin` header validation in MCP Streamable HTTP**

The `Origin` header is checked by Model Context Protocol (MCP) servers that use the Streamable HTTP transport (revision 2026-07-28). Servers MUST validate it on all incoming connections, and the aim is to prevent DNS rebinding attacks. When the header is present and invalid, the server MUST answer with HTTP 403 Forbidden. The body of that response MAY be a JSON-RPC error response that has no `id`.